**`BetaAnalyticsServerToolUse`**

`BetaAnalyticsServerToolUse` is an object type defined in the beta organization Analytics reference of the Claude API. It has a field named `web_search_requests`, whose type is `number`. The reference describes that field as "The number of web search requests made."

```
BetaAnalyticsServerToolUse object
  web_search_requests: number
```